# Worked example: does a tight output cap save money on a Claude coding agent?

A team runs a coding agent loop on the Claude API with Claude Fable 5.2 at `high` effort, its Messages API default. They consider lowering the output cap, the per-turn limit on generated tokens, from 64,000 to 16,384. Anthropic's internal benchmark of about 130 repository tasks supplies figures for an estimate.

**Step 1: cost per attempt.** At list prices, a Fable 5.2 attempt cost $6 USD at 16,384 and $19 USD at 64,000. For reference, Claude Opus 5.5 went from $3 to $4 USD at list prices, and Claude Fable 5.1 from $8 to $13 USD as a customer is billed.

**Step 2: solve rate.** The two Fable 5.2 runs at 16,384 solved 19.5% and 21.1% of tasks. At 64,000 the rate was 77.4%, and at 128,000 it was 78.2%.

**Step 3: divide.** From those rounded costs, $6 over about 0.20 is roughly $30 per solved task, while $19 over 0.774 is roughly $25. The cheaper attempt buys a more expensive solution.

**Step 4: find where the money went.** Attempts stopped by the 16,384-token cap seldom passed. Fable 5.2 had 226 of them, and 20 passed. Fable 5.1 passed 9 of 117, and Opus 5.5 passed 1 of 66.

**Step 5: check the workload.** Another benchmark gave a different answer for a different model. Claude Fable 5.1 at default effort solved 94 problems of a 100-problem SWE-bench Pro subset at 16,384 and 94 again at 64,000. The team therefore repeats steps 1 to 3 on its own tasks before changing the cap.